An instructional coach reviewing a fifth-grade plan notices that the activity says only "students explore," with nothing about what the children are doing or what the teacher should watch for. Anthropic's `k12-lesson-plan-creation` skill is more specific for grades 3–5 science. Its Investigation phase takes 15–20 minutes and can be a lab, a data analysis or an analysis of a scientific text, all for gathering evidence. Students get a clear SEP role, meaning the science practice they carry out: planning an investigation, analyzing data, or constructing an explanation from a text. They record data in a structured format. The plan also names at least three look-fors, each with specific student behaviors and teacher moves, so the coach would see both what students should be doing and how the teacher responds.